# Which Cowork activity type answers which question?

Cowork has several organization-level switches, and the Claude API's compliance activities feed (`GET /v1/compliance/activities`) records each under its own type. Choose the value for the `activity_types[]` filter by the question being asked.

**Could members let Claude act with no approval request?** That is Cowork's "Act without asking" mode. Look for `org_cowork_act_without_asking_mode_enabled`, which allows members to let Claude act without asking for approval, and `org_cowork_act_without_asking_mode_disabled`, after which members can no longer do so.

**Could members let Claude approve its own actions?** That is the "Auto" permission mode, in which Claude approves its own actions after a safety check. The pair is `org_cowork_auto_mode_enabled` and `org_cowork_auto_mode_disabled`. Once it is disabled for the organization, members lose that option.

**Could Claude use websites in a browser pane?** Cowork's in-app browser lets Claude open and use websites in a browser pane during members' Cowork sessions. Turning it on yields `org_cowork_browser_pane_enabled`. Turning it off yields `org_cowork_browser_pane_disabled`, and Claude can then no longer open or use websites in that pane.

**Was Cowork itself turned off?** Filter on `org_cowork_disabled`, the type of the `OrgCoworkDisabled` object, which records that Cowork was disabled for the organization.

| Switch | Type names begin with |
|---|---|
| "Act without asking" mode | `org_cowork_act_without_asking_mode_` |
| "Auto" permission mode | `org_cowork_auto_mode_` |
| In-app browser | `org_cowork_browser_pane_` |

The two modes are the pair most easily confused. "Auto" involves Claude approving its own actions after a safety check, "Act without asking" involves Claude acting without asking for approval, and each has separate activity types.